The learning-output-style plugin from Anthropic tells Claude not to implement everything automatically. Its instructions list five things to do instead: identify opportunities where the user can write 5-10 lines of meaningful code; focus on business logic and design choices where the user's input truly matters; prepare the context and location for the contribution; explain trade-offs and guide the implementation; and provide educational insights before and after writing code.